Why does a TypeScript loop that edits tool results end without appending anything? The Claude API's tool runner (beta), which handles tool execution and conversation state in the TypeScript SDK, caches the turn's tool response. It later adds that cached message to the history automatically, along with the assistant message. An in-place change is therefore already present when the append happens, and `pushMessages` can be left out. The call that exposes the cached message is `await runner.generateToolResponse()`.

```typescript
for await (const message of runner) {
  const toolResultMessage =
    message.stop_reason === "tool_use" ? await runner.generateToolResponse() : null;
  // mutate toolResultMessage in place; no pushMessages call
}
```